An operations engineer at a large reseller runs a nightly job that copies the organization's registered storage buckets into an internal dashboard. There are several hundred of them. Each request brings back only 20, so the job makes dozens of round trips.

Twenty is the default page size of List External Storage, the beta Claude API endpoint at `GET /v1/organizations/external_storage`. The optional `limit` query parameter sets the number of results per page, and it accepts values from a minimum of 1 to a maximum of 1000.

```bash
curl 'https://api.anthropic.com/v1/organizations/external_storage?limit=1000' \
    -H 'anthropic-version: 2026-10-21' \
    -H 'anthropic-beta: efs-2026-10-01' \
    -H "Authorization: Bearer $ANTHROPIC_API_KEY"
```

With `limit=1000`, a few hundred entries fit in one response. At the other extreme, `limit=1` returns only the newest entry, because results are listed newest first.